The `session_thread_id` field identifies the multiagent thread that triggered a webhook event in Claude Managed Agents. It was added on June 9, 2026 to the events whose names match `session.thread_*`. A handler receiving one of those events could read the field to learn which thread was the origin and act on that thread specifically.